**The ARAG Spain connector for Claude: inside and outside its scope**

The ARAG Spain Insurance Products connector, listed in the Claude marketplace, separates informing and pricing from selling and servicing. The table compares the two sides for ARAG Home Rental, ARAG's insurance for residential landlords in Spain.

| The connector can | The connector does not |
|---|---|
| Take natural questions on unpaid rent, legal disputes, tenant-caused damage and other concerns about renting out a home | Issue policies |
| Explain the available protection | Collect payments |
| Ask the minimum questions needed to check initial suitability | Submit applications or leads |
| Let users review their answers | Manage claims |
| Request an indicative annual price from the rental and property details provided | Confirm insurance acceptance |

The left column rests on what the listing says the connector brings together: ARAG-approved product information, guided qualification and access to ARAG pricing services. The stated reason for combining them is that answers should remain grounded in official information.

The right column marks where the conversation stops. A price obtained this way is indicative, and a suitability check is only initial, so neither amounts to acceptance by ARAG. Anyone who wishes to learn more or carry on with the purchase process is given approved ARAG Direct Sales contact details together with opening hours.

Four tools are listed for the connector:

- `calculate_rental_price`
- `get_arag_contact_details`
- `get_rental_product_information`
- `record_ui_action`